Three video streams, one local and two remote, need three windows in a Zoom Video SDK app on Windows. The example in the Zoom plugin's singleton hierarchy guide (anthropics/knowledge-work-plugins) creates `selfWindow`, `user1Window` and `user2Window` with `CreateWindow(...)` and subscribes each user's canvas to a different one. The rule behind it is one window handle, or HWND, per video stream.

```cpp
myself->GetVideoCanvas()->subscribeWithView(selfWindow, ...);
user1->GetVideoCanvas()->subscribeWithView(user1Window, ...);
user2->GetVideoCanvas()->subscribeWithView(user2Window, ...);
```